TypeScript LSP, a language server plugin for Claude Code, supports all major TypeScript and JavaScript file types, according to its listing in the claude.com plugin marketplace. The listing names eight extensions as included: `.ts`, `.tsx`, `.js`, `.jsx`, `.mts`, `.cts`, `.mjs` and `.cjs`. The plugin's code intelligence features, such as go-to-definition and find references, are meant for TypeScript and JavaScript development.